**Q: I'm new to this and saw "Zero-Touch Improvement" mentioned with Delight.ai. Does that mean their customers can already fix agent problems on their own?**

Not at the time of Anthropic's interview with Clara Park, a Sendbird engineer working on Delight.ai. Zero-Touch Improvement is Delight.ai's name for a planned direction, which Park summed up as "AI improving AI." In that design, the agent learns continuously, customers can see what is going wrong and why, and fixes happen without a human in the loop. When she spoke, customers still had to come to Delight.ai to diagnose a problem and deploy a fix. The team's goal, Park said, was for customers to own that work themselves.